# On-Call Runbook: The Scheduled Agent Produced No Output

This runbook covers a scheduled deployment in Claude Managed Agents, where sessions start on a schedule and no client streams them.

**1. Find the session.** Take the `session_id` from the latest `deployment_runs` entry, open it in Console, and list its artifacts (Python SDK):

```python
files.list(scope_id=session_id)
```

**2. Look for a paused tool call.** List the session's events. A call marked `evaluated_permission: ask` is waiting for a `user.tool_confirmation`, and with nobody streaming, it waits indefinitely unless separate code answers. Deny it unless the deployment's owner has supplied a rule that allows it.

**3. Ask why automation missed it.** Two mechanisms should exist:

- A `session.status_idled` webhook handler that lists the session's events and answers paused calls. Confirm that its URL is registered in Console.
- A timer that lists the events of `running` sessions. It is needed because the webhook might not arrive when async tools are enabled. Each call must be answered once.

**4. Suspect external access.** A session that was created successfully may still be unable to reach its services. `sessions.create()` returns a 400 when `limited` networking blocks one of the agent's MCP server hosts, but a wrong credential, or a blocked host contacted only from the sandbox at run time, fails on first use. Interactive jobs with such dependencies catch this with one cheap probe turn before the real kickoff, and jobs without external dependencies skip the probe.

**5. Retest now.** For a deployment, the manual run is the smoke test, and there is no need to wait for the next firing:

```
POST /v1/deployments/{id}/run
```

Repeat step 1 on the new run.